Stable and beta are the two coverage levels for the local and remote session endpoints of Anthropic's Compliance API, which return session transcripts. Stable applies to Cowork, Claude Code, and Claude for Microsoft 365 sessions. Beta applies to sessions in Claude Science, Claude in Chrome, Claude Tag, the new projects experience, and the Claude add-ins for Google Docs, Google Sheets, and Google Slides.